**Restricting an access token to one MCP Server, and avoiding `invalid_target`**

An `invalid_target` error (RFC 8707) is one possible result in MCP Enterprise-Managed Authorization when the client's request for an Identity Assertion JWT Authorization Grant (ID-JAG) names no MCP Server. Another possible result is that a default resource gets used, since the behavior depends on the authorization server. When the request does name the server by its resource identifier, the resulting access token is audience-restricted to that MCP Server. The optional parameter that carries this identifier is `resource`.